**Code review: a Claude API effort sweep harness**

The harness under review compares effort levels on a Claude model that exposes an effort parameter. Its logic, in pseudocode, is:

```text
open one session
for each request in easy_samples:
    for each level in levels:
        set output_config.effort = level
        if level is the lowest: shorten the system prompt
        replay request with live tools
```

**One shared session.** The harness changes top-level effort repeatedly inside a single session. Each such change invalidates the prompt cache, so the measured costs reflect cache damage as well as effort. Open a separate session per level.

**Loop order.** The levels are interleaved within each request. Swap the loops so that all samples complete at one level, in the same stable order every time, before the next level begins. Cache reads then become comparable. Should the cache meters remain materially different between levels, note it and lean on output-side cost.

**The shortened prompt.** Editing the system prompt for one level introduces a second variable. Requests should match byte for byte except for `output_config.effort`, all on one model.

**Live tools.** If any of these tools mutates real state, the replay will repeat that mutation. Stub the tools or target a scratch environment; failing both, restrict the sweep to requests that are safe to replay. A sweep is never worth a production mutation.

**Easy samples only.** Effort curves are flattest on easy tasks, so this sample will tend to make low effort look sufficient. Add a case known to be hard, since the hard tail is where higher effort earns its cost.